An event-ticketing support tool lets Claude navigate the company's help pages, but the developer does not want it to run scripts there. Her dispatcher has no handler for that action, and it would crash if a call ever came in.

With the Claude API browser use tool, a client toolset made of member tools that her application executes, she disables the member in `configs`:

```json
{
  "type": "browser_toolset_20260801",
  "configs": {
    "javascript_exec": { "enabled": false }
  }
}
```

A disabled member is taken out of the tools that Claude receives. Her code still needs a fallback: if a `tool_use` block names the disabled member anyway, the application answers with an error `tool_result` and does not run the call. She adds that branch to the dispatcher. The same handling applies to disabled members of `computer_toolset_20260801`.